Earnings and M&A count as actionable events, while minor analyst notes and non-events count as noise, and an analyst's morning note should tell the two apart. It should also put the most important item first instead of burying the headline, and take a view, since a note that only summarizes news is regarded as useless. Claude receives this guidance in the Important Notes of the morning-note skill in anthropics/financial-services, published by Anthropic.